**Never done anything multimodal. I have photographed intake forms and a stack of sales graphs. Is that the sort of thing Claude handles, and is there a guide to follow?**

Yes on both counts. Extracting content from forms and interpreting charts are example tasks for Claude's vision capability, which lets any Claude model take images as input. The multimodal cookbook recipe gives tips and best-practice techniques for tasks like these:

https://platform.claude.com/cookbook/multimodal-getting-started-with-vision

For example API calls that involve images, see the Messages API reference at https://platform.claude.com/docs/en/api/messages/create.

Before sending your photos, make sure they are clear and that important text is legible and not too small. Review and verify what Claude extracts, especially when the stakes are high.